# Questions about browser sign-in and device-based Conditional Access

*When does a browser sign-in satisfy a Microsoft Entra policy that requires a compliant or managed device?*

Only when the browser is integrated with device identity, because only then does the sign-in carry the device identity claim that the policy evaluates. Examples are a macOS browser with Microsoft's Enterprise SSO integration deployed, and Microsoft Edge signed in with the work account on an Entra-joined Windows device. Device-code sign-in never has the claim.

*Does the browser fallback in Claude Desktop on 3P avoid Conditional Access?*

No. With `browserFallback` (gateway and Amazon Bedrock sign-in, Claude Desktop 19.28495.1 or later), a sign-in can move from the OS identity broker, the operating system's Microsoft sign-in component, to the browser, and your policies apply there as well. A compliant-or-managed-device policy needs a default browser integrated with device identity. A token protection policy means the fallback should stay off.

*What about GCC High and DoD tenants?*

Their gateway, Amazon Bedrock, and Workforce Identity sign-ins run in the system browser, so the same browser requirement holds. The `issuer` in `inferenceGatewayOidc`, `inferenceIdpOidc`, or `inferenceVertexWorkforceOidc` becomes `https://login.microsoftonline.us/TENANT_ID/v2.0`. The matching flow key (`inferenceGatewayOidcAuthFlow`, `inferenceIdpAuthFlow`, or `inferenceVertexWorkforceAuthFlow`) is `browser` or unset, and `http://127.0.0.1/callback` is registered as a redirect URI.

*Can Claude Code in the terminal sign in through the broker?*

It can't. An administrator may allow Claude Code to sign in with the browser instead, after which it can keep a refresh token on the computer.